**Grid mode in `diligence-grid`: what does it actually produce?**

A table built from a folder of documents. In the `diligence-grid` Managed Agent template in anthropics/claude-for-legal, grid mode runs a tabular review against a column schema, which is the list of data points to pull from each document. Each document gets one row and each data point gets one column, and every cell is cited back to a verbatim quote from the underlying document. Under the hood it is the `tabular-review` skill from the `corporate-legal` plugin, running headless across a fleet of extractor workers. The README calls this mode "the M&A diligence workhorse."